Generating antimicrobial peptides, predicting immunogenicity and working with datasets are the activities named in a set of six tools available to Claude for research use only. Four of them have datasets in their names: `create_dataset_upload`, `create_dataset_download`, `list_datasets` and `delete_dataset`. The other two are `generate_antimicrobial_peptides` and `predict_immunogenicity`. Together these six make up the tool list of EDEN by Basecamp Research, the Claude marketplace connector for Basecamp Research's biological foundation model EDEN.